The W3C baggage propagator must be registered with OpenTelemetry for `user.id` to appear on Claude API spans, in every Anthropic SDK other than C#. TypeScript applications need a context manager registered as well. With both in place, the value can still be the obstacle: an ID that contains an email address is dropped by the API. One case can't be fixed in code, because the API never sets `user.id` for organizations with a HIPAA or FERPA data-handling restriction with Anthropic.